Taking an identity provider off all Claude sign-in pages happens immediately and still leaves one way in: the provider's tile in its app dashboard, where such a tile exists. After someone uses the tile, Claude prompts them to confirm their email address. Parent organizations enrolled in centralized management get this control with the split domains beta, on Enterprise plans and Claude Platform. It's under the setting "Show this identity provider on the sign-in page?", and the option is named **Hidden at sign-in**.